**Q: Does it matter where I save a Claude Office add-in export? And what's the `umask 077` in the Mac command for?**

It matters, because the export contains credentials and should be treated as a secret. The `claude-for-msft-365-install` plugin's scripts set no permissions, so the copy is only as private as its folder. Avoid shared locations.

By default, a folder created directly under `C:\` is readable by every user of that PC, and a new folder directly in a macOS home folder is readable by every local account on that Mac. That is why the macOS example runs under `umask 077`:

```bash
(umask 077; ./scripts/export-addin-data.sh --out ~/claude-export)
```

A folder that already exists keeps the permissions it has.